"The encryption key couldn't be added." appears on claude.ai when the check on a customer-managed encryption key (CMEK) fails. **Add** on claude.ai runs the same check as **Verify** in the Claude Console, so the cause is among the verification failure causes for the key's provider: AWS KMS, Google Cloud KMS, or Azure Key Vault. On AWS KMS, one example is a wrong organization ID in the key policy.